# How to Vet a Local MCP Server Before and After Installing It

These steps apply to a third-party Model Context Protocol (MCP) server that will run as a process on a machine you control. They lower the odds of a bad trust decision; none of them proves what the server will do.

1. **Find out who publishes it.** Trace the package back to a source repository and to a real maintainer or organization. Look at that repository for activity that is both recent and plausible.
2. **Compare the package name with the documentation.** Typosquatting, which means publishing a package under a lookalike name, is the cheapest attack there is. Confirm that the name you are about to install is exactly the one the server's documentation refers to.
3. **Look for provenance metadata.** Favor a release that comes with a signature, a build attestation, or an SBOM (software bill of materials). These let you verify who built the artifact and what it contains, down to the MCP SDK and version inside it, which you will need to know when a vulnerability is announced in an SDK.
4. **Install one specific version.** Avoid `latest`, since an auto-update could otherwise bring in a compromised future release. Decide at the same time how you will update on purpose: once a security advisory covers your pinned version, the pin is the thing keeping you vulnerable.
5. **Read the tool list before relying on the server.** Most MCP clients can display each tool's description. The MCP Inspector is another route, listing every tool a server exposes with no model in the loop. Remove the server if any description carries instructions that have nothing to do with that tool's job.